**My understanding is that a vendor-check report from Anthropic's legal plugin still needs a lawyer to compare it with the actual contracts. Is that right?**

That is right. The vendor-check skill in Anthropic's Legal Productivity Plugin carries an explicit notice on this point: "This command assists with legal workflows but does not provide legal advice. Agreement status reports should be verified against original documents by qualified legal professionals." The notice separates workflow assistance from legal advice, and it names both what the report should be checked against, the original documents, and who should check it, qualified legal professionals. The plugin's README has a similar disclaimer for the plugin as a whole, saying that AI-generated analysis should be reviewed by licensed attorneys before being relied upon for legal decisions.